**Why an Enterprise member has more model access than one role gives**

Several rules can leave a "Custom" member with more than a single custom role permits. Models granted by any of their roles add up, within what the organization enables, and the loosest effort cap among the roles prevails. Haiku models stay on in every case, since disabling them isn't possible. For members with Auto in the unified Claude experience, model access and effort limits on Haiku 5.5, Sonnet 5.5, and Opus 5.5 are overridden once the organization enables the model router, a beta feature.